Claude Cowork plugins are file-based and written in markdown. This makes them portable, version-controllable and editable by anyone who can write a how-to doc, and no engineering team is needed to build one. Anthropic's own Legal plugin is the company's example: a product lawyer built it in an afternoon by pointing Claude at the team's existing memos, risk frameworks and policy documents.